**`multiagent_20261001` and advisors on Amazon Bedrock**

`multiagent_20261001` is a multiagent type that Claude Managed Agents on Amazon Bedrock (beta) doesn't offer. Advisors are missing from the Bedrock version as well. Multiagent orchestration is still possible there, with a single option: the `coordinator` type. A design written for the Claude API that depends on `multiagent_20261001` or on advisors can't use them on Bedrock.